Support agents at a verified router manufacturer receive screenshots of admin panels along with customers' typed complaints. Their troubleshooting tool currently asks agents to retype what each screenshot shows before anything goes to the model.

The retyping step can go. Claude Mythos 5.1 accepts text and images as input, so the tool can send the screenshot together with the complaint. The reply is text, which suits written repair steps, but the model doesn't return an annotated picture.

Dates matter for this product too. Claude Mythos 5.1's training data cutoff is June 2026. Its reliable knowledge cutoff, the date through which its knowledge is most extensive and reliable, is also June 2026. For routers launched later, the tool should include the manual in the request. The model is limited to organizations verified through Anthropic's verification programs.